**Batching 25 projects, classic ones included, in one call**

*I assumed any project ID works with the remote session filter and that I could send them all at once, maybe narrowed to one user. True?*

No on each count. The `project_ids[]` filter on the Compliance API remote session list (`GET /v1/compliance/apps/sessions/remote`, Claude Enterprise) has these limits:

- Between 1 and 10 IDs per request.
- Only projects in the new projects experience, which List projects marks with `is_coordinated` set to `true`.
- At most 5,000 sessions across the chosen projects combined.
- No `user_ids[]` in the same request.

Breaking any of them returns a 400, as does a request covering more than one organization. Drop the classic projects and split the rest into batches that fit.